Reading source files, changing them, committing and pushing a branch are all within an agent's reach once a repository is mounted in a Claude Managed Agents (beta) session. The `git` commands behind those steps run through the `bash` tool. One job remains uncovered, which is generating a pull request, because the mount grants only file and git access. The mount that supplies these abilities, with that limit, is the `github_repository` resource, and pull requests additionally call for GitHub MCP server access.